D2, D4, D7 and D13 are the existing detectors that an adjudicate-time check can be listed as sharpening in Anthropic's anthropics/healthcare fraud-detection skill. Such a check is a markdown file covering a recurring pattern that calls for judgment. Each proposed check is reported with its pattern, the detector it sharpens and the text destined for `checks/<slug>.md`, and all of this appears in `proposed-detectors.md`.